A product-tagging service built on Claude has reached an accuracy that no longer improves, however its prompt is edited. Responses are still slow, and nobody has tried to speed them up. The developer wonders whether tuning is over.

The Claude API skill's hill-climbing workflow (`/claude-api hillclimb`), a loop of changing an app and rescoring it on a fixed eval, offers a change of target once the original goal has plateaued. The candidate is the untried guardrail metric or performance field with the most headroom, which here is latency.

Another round then runs with the analyzer, the subagent that studies the eval transcripts, pointed at that target under the constraint of not regressing what is already won. Tagging accuracy must hold. The workflow asks the developer first, since she set the goal and may consider the work done.